**Session time, API wait time and code changes**

How long a Claude Code session has run and how long it has waited on the API are separate numbers, both given in milliseconds to a status line script through its stdin JSON. Waiting time is `cost.total_api_duration_ms`. Running time is `cost.total_duration_ms`, which keeps adding up when you resume a session but does not count the period when the session wasn't running. For the amount of code changed, read `cost.total_lines_added` and `cost.total_lines_removed`.

```json
{
  "cost": { "total_duration_ms": 45000, "total_api_duration_ms": 2300 }
}
```